**Q: Difference between `create_a_whiteboard` and `create_a_whiteboard_by_script` in Zoom Whiteboard MCP?**

Both tools create a Zoom whiteboard, and the plugin's descriptions differ on input. The Zoom plugin, a partner-built plugin in Anthropic's knowledge-work-plugins repository, describes the purpose of `create_a_whiteboard` simply as "Create a whiteboard." It describes `create_a_whiteboard_by_script` as creating a whiteboard using scripted content or structured input.

The same caution applies to each. The plugin's Whiteboard MCP guide lists both tools as available on the Whiteboard MCP surface and says to validate their request schema, the expected shape of the request, before use. Neither one is marked as covered by the guide's read workflow.